A climbing gym's membership assistant has grown into dozens of agents, and its developer wants a cron script that checks whether one named "Belay Coach" still exists. Her first try printed a lone `"name"` line with no ID, because the JSON was spread over many lines.

The `ant` CLI, the command-line tool for the Claude API, has a format for this case. With `--format jsonl`, a list command writes each item as a single line of JSON, so line-based tools such as `grep` and `head` return complete items. List endpoints also auto-paginate, so the script needs no paging loop of its own.

```bash
ant beta:agents list --format jsonl | grep "Belay Coach"
```

A match comes back as the entire agent object, ID included. Agents are a beta resource, which is why the command starts with `beta:`.